**Q: How was Token Weather tested? And in one screenshot the band says 81% while Claude Code says 90%, which looks like a bug to me.**

The gap is expected. Token Weather was tested in Claude Code with Claude Haiku 4.5 on a test repo of five 42 KB source files. Three turns, each reading more files, moved the band from ☀ 18% to ☂ 67% to ☇ 81%. At the 81% reading, Claude Code's own notice said 90% because that notice counts toward the auto-compact point. The mod's percentage is measured against the full context window, and the auto-compact point is lower than that, so the two figures can differ.